**Q: What exactly makes an agent "always-on"? Is it a different kind of agent loop?**

The loop is the same. William Hu's Claude Platform guide "Building always-on agents," published November 13, 2026, describes always-on agents as agents that run indefinitely and are stateful and proactive. Stateful means they manage context across sessions, and proactive means they take actions without direct supervision. Underneath, they use the core loop that other agents use. What sets them apart is the surrounding architecture, which is built from primitives that control three things: when the agent wakes up, what carries over between runs, and how the agent's work reaches the user.